**Q: What does a single write-up from the idea-generation skill look like?**

The idea-generation skill in anthropics/financial-services tells Claude to present each idea that passes a screen under this heading:

```
**[Company Name] — [Long/Short] — [One-Line Thesis]**
```

A table follows, giving a value and a comparison with peers for market cap, EV/EBITDA (NTM, next twelve months), P/E (NTM), revenue growth, EBITDA margin and FCF (free cash flow) yield. The thesis takes 3-5 bullets covering why the stock is mispriced, what the market is missing and the catalyst to realize value. Key risks state what would make the idea wrong. Suggested next steps close the write-up, with options such as building a full model, deep-dive diligence or an expert call.